Typing a Claude 4.5 model's name without its snapshot date is allowed on the Claude API, and the request goes to the newest dated snapshot within that minor version. The trade-off is stability: Anthropic's guarantee that the underlying model stays constant applies to model IDs for their lifetime and excludes these shorter names. They are called aliases. For Claude Haiku 4.5 the alias is `claude-haiku-4-5`, and a developer who needs the guarantee sends the dated ID `claude-haiku-4-5-20251001`.